Group DMs, which are Slack direct messages among several people, have no scope of their own in Claude Tag. An admin therefore can't attach a bundle to one group DM or turn Claude off in just one. Every group DM in a workspace is controlled together, and Claude works there with the bundles, instructions, and repositories on the workspace's page and on the **Slack** page.